The **Validate** button in the Claude plugin directory's developer portal runs every directory check against your repository and gives you a report before you submit anything. To reach it:

1. Open claude.ai/directory/manage and select **Submit new**.
2. When asked **What would you like to submit?**, select **Plugin bundle**.
3. On the **Source** step, enter the repository.
4. Select **Validate**.

The report lists each finding with its result and, for many findings, a fix.